**Choosing an MCP tunnel certificate option by constraint**

Where may the certificate authority (CA) key live? That question comes first for a Claude Enterprise MCP tunnel. If the key cannot be in the deployment, the answer is **Your own server certificate**, at the cost of creating a dedicated CA and handling issuance and renewal yourself. Next, if the deployment cannot hold a setup token or reach `api.anthropic.com`, pick **Your own CA**, where you create the CA. With neither constraint, **Setup token** remains. The last two options both place the CA key in the deployment.